**Q: How can I tell whether our Enterprise Frontier Safeguards application actually went through? I hit submit after opening the vendor's link and got no obvious confirmation.**

Look at the application's page in Anthropic's Verification Portal. A submitted application for Enterprise Frontier Safeguards (EFS, in beta) shows the status **In review**. That's your sign that it was sent, and Anthropic's review can take several weeks.

The other outcome is a message, in place of that status, saying your organization isn't eligible yet. In that case the portal didn't send the application at all. Nothing is under review, and no decision will follow, so waiting for an email from Anthropic won't produce a result.